**I assumed the 30/60/90 part of the HR plugin's `/onboarding` template has three goals for each milestone. Correct?**

Only the first milestone has three. The output template of the `/onboarding` skill, in the `human-resources` plugin of Anthropic's anthropics/knowledge-work-plugins repository, provides three slots for 30-day goals, each marked `[Goal aligned to role]`, then two slots for 60-day goals and two for 90-day goals. That makes seven goal slots in total. The template also includes a Tools Access Needed table, which lists each tool, its access level and whether it has been requested:

```markdown
### Tools Access Needed
| Tool | Access Level | Requested |
|---|---|---|
| [Tool] | [Level] | [ ] |
```